**Naming and describing a tool in Ruby MCP**

*Q: Newbie question: how do I tell clients what my Ruby MCP tool is called, what it does and what arguments it takes?*

A: Put class-level declarations in the tool class. The Ruby MCP SDK (`mcp` gem) offers `tool_name`, `title`, `description`, `annotations` and `input_schema`, among others. Here is a shortened version of the weather tutorial's alerts tool:

```ruby
class GetAlerts < MCP::Tool
  tool_name "get_alerts"
  title "Get Weather Alerts"
  description "Get weather alerts for a US state."
  annotations(
    read_only_hint: true,
    destructive_hint: false,
    idempotent_hint: true,
    open_world_hint: true
  )
  input_schema(
    properties: {
      state: { type: "string", minLength: 2, maxLength: 2 }
    },
    required: ["state"]
  )
end
```

`input_schema` describes the arguments, and `annotations` carries behavior hints for the host. The logic itself belongs in a `call` class method.